**Questions and answers about Azure MCP Server in the Claude marketplace**

*What does Azure MCP Server connect?*
Its Claude marketplace listing names two parties: AI agents and Azure services. The server is meant to link them, and the listing calls the resulting connection "seamless."

*Which standard does it follow to make that connection?*
It follows the Model Context Protocol, or MCP. According to the listing, the server is an implementation of the MCP specification, the document that defines the protocol and that is published at modelcontextprotocol.io.

*Are the Azure tools spread over several servers?*
The listing says they are not. It describes the plugin as holding all Azure MCP tools in a single server, so by its account one server carries the whole set.

*What kind of product is it, and what does it supply?*
Azure MCP Server appears among the plugins in the Claude marketplace on claude.com. What it supplies, in the short description under its name, is MCP "integration and tooling for Azure."

*Can it be used with Claude?*
Yes, the plugin can be added to Claude. Its marketplace page carries a link labeled "Add to Claude," which opens in a new tab.

*Whose claims are these?*
The statements about the single server, the MCP implementation and the quality of the connection all come from the plugin's own listing in the Claude marketplace.